**I'm writing error handling for the call that fetches a Claude Message Batch. Which error codes are specific to it, and where in the body do I read them?**

The Claude API's Retrieve a Message Batch endpoint (`GET /v1/messages/batches/{message_batch_id}`) has two listed error codes, and both arrive with HTTP status 400:

- `claude_code_key_creator_not_member`
- `organization_on_hold`

Each one appears as the value of `error.details.error_code` in the response body. Because the two share status 400, the status line alone won't tell them apart, so have your handler read `error.details.error_code`.

These are not the only failures possible. This endpoint, like any method of the Claude API, can also return the general HTTP errors, so your code needs a path for those as well.